**Decision guide: which streaming refusal handling does your platform call for?**

Safety classifiers can stop a Claude response partway through a stream, an outcome called a streaming refusal. The behavior is always on in the Messages API and in Managed Agents, so plan a handler for whichever API you use. Three questions settle what the handler needs.

**1. Which platform do you use?**

- The Claude API and Claude Platform on AWS support streaming refusals in two APIs. The status is available for the Messages API and beta for Managed Agents, and both cover all models.
- Amazon Bedrock, Amazon Bedrock (bedrock-runtime), Claude Models on Google Cloud (Anthropic managed), Claude Models on Google Cloud (Google managed) and Microsoft Foundry have streaming refusals available through the Messages API, for all models. Managed Agents support isn't listed for these five.

**2. Which API do you call?**

- With the Messages API, check for `stop_reason` `"refusal"` when the stream ends.
- With Managed Agents, inspect `stop_details.type` and `stop_reason.type` on the `session.status_idle` event. A value of `"refusal"` in either means the turn was refused.

**3. Do you want another model to answer after a refusal?**

Fallback retries the refused request on a different model. Server-side fallback does so inside the API, and client-side fallback does so in the SDK. Claude Haiku 5.5 limits both options: it has no server-side fallback, and client-side fallback retries only some of its in-stream refusals. The client-side fallback reference lists which ones for each SDK.